Migrating from another web-data provider, building on an API, setting up a CLI, enriching data in bulk, making evidence-based decisions and running deep research each have a matching skill: `migrate-to-parallel`, `parallel-api`, `parallel-cli-setup`, `parallel-data-enrichment`, `parallel-decide` and `parallel-deep-research`, in that order. Together with `parallel-subagent`, they are what the marketplace listing shows as included in the Parallel plugin for Claude.